**Worked example: backgrounding a Claude Code session during a test run**

Priya started a Claude Code session in her terminal, and Claude is running her test suite as a foreground shell command. She wants to look at another session in agent view, the research-preview screen that lists background sessions, without opening a second terminal.

Her prompt is empty, so she presses `←`. In a session started in the same terminal, that key sends the session to the background and opens agent view with its row selected. The shortcut is active because she hasn't turned off `leftArrowOpensAgents` in `/config`.

The move isn't instant, since a tool is running. Claude Code waits up to about ten seconds for the tool to finish. Her tests take longer than that, and a foreground shell command stops when the session moves; Claude may then run it again in the background session. To avoid losing the run, Priya presses `Ctrl+B` during the wait, turning the tests into a background command that keeps going. The session moves, and Claude continues its response there.

Other situations would have played out differently:

* With a foreground subagent running or a permission prompt awaiting her answer, Claude Code would have waited longer.
* Pressing `←` again would have moved the session right away, at the cost of restarting any running foreground subagents from the beginning.
* On seeing `Backgrounding cancelled`, she would have done what the message said and pressed `←` once more.

Later she selects the row and presses `→` (`Enter` also works) to attach. The full interactive session replaces agent view, and Claude posts a short recap of what happened while she was away.